A release manager needs an agent that can do date arithmetic in a shell and also look up versions in her company's internal package registry, which only her own code queries. She wondered whether that required two agents.

One Claude Managed Agents agent handles both, because the `tools` list can hold the prebuilt toolset (bash, file read/write/edit, search) alongside a custom tool, one she defines and runs herself. In the Python SDK:

```python
agent = client.beta.agents.create(
    name="release-notes-helper",
    description="Looks up a package version and reports on it.",
    model=MODEL,
    system="You are concise. Use tools when they help.",
    tools=[
        {"type": "agent_toolset_20260401"},
        {
            "type": "custom",
            "name": "get_latest_version",
            "description": "Return the latest released version of a package on the internal registry.",
            "input_schema": {
                "type": "object",
                "properties": {"package": {"type": "string"}},
                "required": ["package"],
            },
        },
    ],
    betas=BETAS,
)
```

`MODEL` is a model ID such as `claude-sonnet-5-5`, and `BETAS` is her list of beta names. The returned object has `agent.id` and `agent.version`; she passes `agent.id` when creating a session.